**Which account is this agent running under?**

A support engineer keeps asking customers which login and which backend their installation uses, and the answers are often wrong. He asks the team behind the app, which is built on the TypeScript Agent SDK, for an "About" screen that shows these details.

The SDK describes them with `AccountInfo`, the account information for the authenticated user:

```typescript
type AccountInfo = {
  email?: string;
  organization?: string;
  subscriptionType?: string;
  tokenSource?: string;
  apiKeySource?: string;
  apiProvider?: string;
};
```

All six fields are strings, and all six are optional, so the screen needs a fallback for any that are missing. The backend question is answered by `apiProvider`, which names the API backend with a value such as `"firstParty"` or `"bedrock"`.

```typescript
function backendLabel(account: AccountInfo): string {
  return account.apiProvider ?? "not reported";
}
```